**What's the JSON for an inline text doc with citations on? And is uploading mandatory?**

Uploading is optional. A plain text document for the Claude API citations feature can be sent inline or referenced by a Files API `file_id`. The inline version is a `document` block whose `source` has type `text`:

```json
{
  "type": "document",
  "source": {
    "type": "text",
    "media_type": "text/plain",
    "data": "Plain text content..."
  },
  "title": "Document Title",
  "context": "Context about the document that will not be cited from",
  "citations": { "enabled": true }
}
```

Put your text in `data`; that is what Claude can cite. Both `title` and `context` are optional, and they are passed to the model but never cited from. The block goes in the message's `content` list on the Messages API, alongside a `text` block holding your question.